**`CLAUDE_CODE_RESUME_HINT_COMMAND`**

`CLAUDE_CODE_RESUME_HINT_COMMAND` is meant for a program that starts Claude Code. The program sets it so that the exit hint, the message that names a resume command when Claude Code exits, shows the program's own resume command. Claude Code 2.1.323 added the variable on November 12, 2026.